Working on a train with a small laptop, a consultant finds Claude Code stalled on a delete. No buttons are visible, only her context-window forecast above the prompt, and ten minutes later the command is refused.

Two mods are competing for one spot. Blast Radius, which holds risky shell commands for approval, needs a terminal about 144 columns wide or more for its side pane. Narrower terminals get its report in the band above the prompt, and only one mod can use that band at a time. If another mod that draws there takes it, such as Token Weather (her forecast) or Replay Theater, the Proceed and Cancel buttons may not show, and the command is refused after 10 minutes.

The README offers two fixes for anyone relying on Blast Radius: use a wider terminal, or turn the other mod off.